Turn-scoped system messages, a Messages API beta enabled by the header `mid-conversation-system-clear-at-2026-08-21`, are mainly used for per-turn reminders in a tool loop. Whenever the model should see the reminder, the application appends a `role: "system"` message with `clear_at: "next_user_message"` after the `user` message that carries the `tool_result` blocks:

```json
{
  "role": "system",
  "clear_at": "next_user_message",
  "content": "First privately list what you need next; then request every item that doesn't depend on another's result in this one response."
}
```